Halfway through tidying a two-hour transcript, a podcast editor's app has to tell Claude Opus 5.6 that the episode must now come in under 40 minutes. The developer wants the long conversation so far to keep being read from cache.

A prompt cache hit on the Messages API has one strict condition: up to the cache breakpoint, the request prefix must match a recent request exactly, byte for byte. A mid-conversation system message, which is an entry in `messages` with the role `"system"`, meets that condition because it is added at the end of the history. Nothing ahead of it changes, the existing cache entry still matches, and the new message alone is handled as fresh input.

In Python, after the latest user turn:

```python
messages.append({
    "role": "system",
    "content": "The finished episode must run under 40 minutes.",
})
```

Resend `tools`, `system` and the earlier messages exactly as before.